To learn what potential customers actually do rather than what they think they would do, an interviewer asks about the past. "Tell me about the last time you dealt with this problem" serves that aim, while the future-facing "would you use something like this?" is a rookie mistake. Help with ordering the questions, catching leading or overly broad ones, and writing follow-ups for deflections and vague replies can come from Claude, according to Anthropic's guide "The Founder's Playbook: Building an AI-Native Startup."